**After I turned on `strictAllowlist` in Claude Code, hosts that my repo's settings allow began getting denied. What exactly counts as "the allowlist" here?**

For `sandbox.network.strictAllowlist`, which denies sandboxed commands any host outside the allowlist, the allowlist consists of `sandbox.network.allowedDomains` plus the domains from allow rules that apply to the sandbox. If `allowManagedDomainsOnly` is set, it shrinks to the managed settings entries alone.

Two things drop out while `strictAllowlist` is on: a repository's allowlist entries and auto mode's per-command allowed domains. Claude Code ignores both, which explains the denials you see. To get those hosts allowed again, list them outside the repository, for example in your user settings, or in managed settings when `allowManagedDomainsOnly` is set.